**Q: Someone told me the Zoom plugin's sample router figures out intent with plain keyword matching. True?**

Yes. In the example `zoom-general` router from the Zoom plugin in Anthropic's knowledge-work-plugins repository, `detectSignals` lowercases the query and sets 19 boolean signals, each by checking whether any phrase in a keyword list occurs as a substring. A small `hasAny` helper does the check:

```ts
const hasAny = (q: string, words: string[]): boolean => words.some((w) => q.includes(w));

webhooks: hasAny(q, ['webhook', 'x-zm-signature', 'event subscription', 'crc']),
oauth: hasAny(q, ['oauth', 'pkce', 'authorization code', 'account_credentials', 'token refresh']),
```

So `webhooks` fires on "webhook", "x-zm-signature", "event subscription" or "crc", and `oauth` fires on "oauth", "pkce", "authorization code", "account_credentials" or "token refresh". The `mcp` signal responds to phrases such as "zoom mcp", "mcp server", "tools/list", "tools/call" or "semantic meeting search".